Tomás maintains an inventory-lookup server for a warehouse team. His test client works without ever asking the server to describe itself, so he is tempted to skip that handler and ship sooner.

Under Model Context Protocol (MCP) version 2026-07-28, he cannot skip it. The obligation around `server/discover`, the request that asks a server to advertise its protocol versions, capabilities and other metadata, is deliberately uneven. Servers MUST implement it. Clients MAY call it but are not required to, because version negotiation can also happen inline through the `_meta` object carried on each request. That explains why his test client can work without calling it, but another client is free to send the request at any point. Tomás therefore adds a handler for `method: "server/discover"` that returns a `DiscoverResult`.